The Sales & Marketing (S&M) expense template is part of Task 2, Financial Modeling, in the initiating-coverage skill, which ships in the equity-research plugin of Anthropic's financial-services repository on GitHub. It belongs to Step 3, Model Operating Expenses. The template builds Total S&M from five rows: S&M headcount, S&M compensation per head, S&M personnel costs, marketing spend and S&M other costs. A final row shows that total as a % of revenue.